**I saw an "analysis delegate" mentioned for the Claude for commerce merchant agent. Must I run it, and could it alter my data or query without limit?**

It's optional, and it can do neither. The analysis delegate runs read-only queries, and those queries operate under a time and size budget. It belongs to the performance side of the merchant agent, which is the agent for store operators in the open-source Claude for commerce blueprint. On that side, the agent explains how the business is doing: why a metric moved, which segment drove the movement, and how the pace looks against a comparable period. The blueprint's retail example shows the delegate working over a SQL view with fictional data.